Coverage of the Model Context Protocol (MCP) specification in the MCP connector is narrow at present. This beta Claude Platform feature exposes a remote server's MCP tools through the Messages API, so Claude can call them during a request. Tool calls are the one piece of the specification's feature set that is currently supported, and the connector does not handle the rest.